Seconds after editing her Deployment, Hannah ran a test through Claude Code's self-hosted Agent Proxy, saw it pass, and told her team that the new configuration was live. Later she couldn't say which pod had answered.

The timing makes that result unreliable. After you change the Agent Proxy's Kubernetes Deployment, old pods can keep serving requests until the rollout finishes, and they do so with their old settings, secrets file, and request hook. A check can pass on one of those old pods and tell you nothing about the change.

She should wait for the rollout first, using `kubectl rollout status` on the Deployment. After the success message, she lists the pods and checks the proxy once none is `Terminating`.